**Q: My desktop automation agent ran fine on Claude Opus 5 with `computer_20251124` and the beta header. I assumed the tool would work on any newer model. Why the 400 on Claude Fable 5.2?**

That assumption doesn't hold. Claude Opus 5 accepts the earlier `computer_20251124` computer use tool with its beta header, but Claude Fable 5.2 and Claude Mythos 5.2 respond to it with a 400 error. Amazon Bedrock is the one platform where that error doesn't apply.

Everywhere else, declare the computer use toolset, `computer_toolset_20260801`, in place of the old tool. Renaming the type is only part of the work: the agent loop also has to be updated for the toolset.